**HubSpot `notes` object**

The `notes` object is one of HubSpot's five engagement types, alongside calls, emails, meetings and tasks, and it is reached at `/crm/v3/objects/notes`. The HubSpot CRM API endpoint reference in the `hubspot` plugin of anthropics/claude-tag-plugins lists two key properties for it: `hs_note_body` and `hs_timestamp`. The second one is required when the note is created. Both can be requested by name through the comma-separated `properties` parameter.

```
GET /crm/v3/objects/notes/{id}?properties=hs_note_body,hs_timestamp
```